A Bundle target is one attachment of a Claude Tag Bundle, a named set of access for Claude, to a place in Slack. The kind of place sets the reach. With a channel as the target, Claude can use the Bundle in that channel. With a workspace as the target, Claude can use it across the workspace, in public and private channels alike. Bundle targets are part of the beta Claude Tag API for Claude Enterprise organizations.